Sales manager Kofi has to delete a few chats on his new laptop so that a fresh import can restore their missing attachments. Since the move, he has kept working in one of them and built a pitch deck there.

Deleting would cost him that work. In Claude Desktop on third-party (3P), deleting an imported chat or task removes anything added to it since the import. Deleting a chat also removes the live artifacts, designs, and slide decks made in it. Importing the new export file doesn't bring back what he made or changed on the new device.

Before deleting, Kofi saves a copy of each item he needs on the new laptop. He exports a design or deck to a file and saves a live artifact as a PDF. He opens every copy to confirm it has what he needs, then deletes the chats.